**Claude Code artifacts: definition and scope**

Claude Code, which Anthropic offers as a command-line interface (CLI) and in a desktop app, gained the ability to turn its work into shareable artifacts in a beta announced on June 18, 2026. An artifact, in this sense, is a live, interactive web page. Claude Code builds the page from the full context of a session.

Two properties define the feature. The first is the input: the page draws on the full session context. The second is timing: the page is live, and it updates as the session continues to work. A page published partway through a task keeps changing as that task moves on.

Anthropic's announcement gave four examples of what such a page can be:

- pull request walkthroughs
- system explainers
- dashboards
- release checklists

The changelog entry filed the feature under the Engineering department and illustrated it with a Claude Code terminal publishing a returns dashboard as an artifact with a claude.ai link. Its one-line summary read: "Capture a session as a live web page, like a PR walkthrough or a dashboard, that updates as the work moves on."